"I saved the chart," says Claude's reply in a gym's attendance dashboard, and the Go backend has been scanning that sentence for a file name. The code execution tool on Claude Platform, which runs Claude's code on the server side, lists the files Claude wrote inside its result blocks. In the Anthropic Go SDK they sit in `b.Content.Content`, and each entry has one `FileID`. The same iteration works on `BashCodeExecutionToolResultBlock` and on `CodeExecutionToolResultBlock`, so collect from both.

```go
var fileIDs []string
for _, block := range response.Content {
    switch b := block.AsAny().(type) {
    case anthropic.BashCodeExecutionToolResultBlock:
        if b.Content.Type == "bash_code_execution_result" {
            for _, output := range b.Content.Content {
                fileIDs = append(fileIDs, output.FileID)
            }
        }
    case anthropic.CodeExecutionToolResultBlock:
        for _, output := range b.Content.Content {
            fileIDs = append(fileIDs, output.FileID)
        }
    }
}
```

Each id can then go to `client.Files.Download` to fetch the chart itself.